**Reporting an unexpected response when resuming a Claude turn**

A developer who resumes unfinished Claude turns with resumption tokens may receive a response that looks wrong and want Anthropic to know about it. This token-based continuation is the Claude Platform feature called Resumable Messages, currently in beta under the `resumption-2026-10-08` header. Such a report goes to Anthropic support, and it has to identify which response behaved unexpectedly. The value to send for that purpose is the response's request ID.